**Q: I just installed the Zoom Plugin for Claude. Does it have anything on debugging Zoom Phone, or only on building meeting apps?**

It covers Zoom Phone debugging too. The Zoom Plugin is a partner-built Claude plugin in the anthropics/knowledge-work-plugins GitHub repository, and it ships a Phone troubleshooting guide at `skills/phone/troubleshooting/common-issues.md`. Five common problems are covered, each with a short list of checks: a Smart Embed event listener that receives nothing, API calls that fail with 401 or 403 even though OAuth works, data fields that go missing after migration, URI launches that behave inconsistently, and call handling API patches that fail.